makebox-ghl-calendar-sales is among the skills that come with MakeBox for GoHighLevel, the Claude marketplace plugin connecting the GoHighLevel CRM to Claude through MakeBox MCP. It reviews four kinds of GoHighLevel information: calendars, appointments, sales opportunities and pipelines. The review takes place in an authorized GoHighLevel location, which is the scope that the plugin's listing gives for it.